`/discord:access` pairs your account with the Claude Code Discord channel and sets its access policy. The channel is a research preview plugin that pushes Discord messages into a running session. While Claude Code runs with `--channels`, DM your bot on Discord and it answers with a pairing code. Back in Claude Code, run:

```
/discord:access pair <code>
```

Follow up by locking down access so only your account can send direct messages:

```
/discord:access policy allowlist
```